Close calls on wage and hour questions are flagged for a human to review in Anthropic's Employment Counsel Plugin, even though the answer cites the applicable rule. The plugin's README pairs this behavior with a caution that classification decisions have consequences. The skill that works this way is wage/hour Q&A, invoked as `/employment-legal:wage-hour-qa [question]` in the `employment-legal` plugin of the claude-for-legal repository.